A request succeeds, yet the `scores` field holds just `{}`. In Claude structured outputs, this happens when an object lists no keys: the API lets the schema through, and Claude has nothing it is allowed to put inside. A field typed as `dict` in Python or `z.record()` in TypeScript leads here, because those SDKs send it as an object with empty `properties`, the shape shown below. Rules can differ in places for Claude 5.5 and earlier models.

```json
"scores": {
  "type": "object",
  "properties": {},
  "additionalProperties": false
}
```